Your Anthropic credentials are exposed to the Terraform provider that you run, so a copy installed from an unofficial address could read them. For Claude Platform resources, a single address is official. Put it in `main.tf`, then run `terraform init`, which performs the installation from the Terraform Registry:

```hcl
terraform {
  required_providers {
    anthropic = {
      source = "anthropics/anthropic"
    }
  }
}
```

That address, `anthropics/anthropic`, identifies the Anthropic Terraform provider, currently in beta.